# Troubleshooting: Sign-in Fails for Claude's Microsoft 365 Connector (Work or School Account)

**Symptom: an error appears during authentication.**
Missing tenant-wide consent produces this error. Every Microsoft Entra tenant needs a Microsoft Entra Global Administrator to grant a one-time consent before its users can connect Microsoft 365 to Claude. If you don't hold that role, ask your admin whether the consent has been granted. On Team and Enterprise plans there is a second prerequisite: the Claude organization's Owner or Primary Owner must enable Microsoft 365 for the organization.

**Symptom: Microsoft repeatedly asks you to verify, or returns you to the sign-in page.**
A Conditional Access policy may be blocking the connection. Raise it with your Microsoft Entra admin.

**Other checks for a failed sign-in:**

- *Account type.* Confirm that you chose "Work or school account." A work or school account can't sign in through "Personal account." If Claude didn't ask which account to connect, sign in with the work or school account.
- *License.* Confirm that your Microsoft 365 license is active.
- *App approval.* Your IT team may need to approve third-party app access. Where the organization restricts unapproved apps, ask your admin to check the organizational policies.
- *Blocked popups.* Ad blockers and privacy extensions might block authentication popups. Disable them, or try a different browser.
- *Browser data.* Clear cookies and cache, then try again.